Four engineers build a dental-lab ordering portal, and each has a different experience of the same claude.ai admin screen. One can switch it off, one can record sign-offs, one can only read, and one never sees it. They suspect a browser bug.

The differences come from their roles. On the Security posture page (headed **Security Center**, under **Organization settings** in claude.ai), a member's role decides four things: whether the member can see the page, attest on it, clear an attestation, and turn the page off and on. An Owner can do all four. **Can manage** on a custom role allows the first three, and **Can view** allows only seeing.

One condition precedes all of this: a role gives access only if Security posture is available to the organization. Without that availability, no role assignment opens the page.